For building and deploying AI workloads with Blaxel, the Claude plugin marketplace lists a plugin that packages two agent skills together. Creating cloud sandboxes and deploying agents is the job of the SDK skill, whose identifier is blaxel-sdk. Command-line management of Blaxel resources falls to the CLI skill, identified as blaxel-cli. The plugin containing both skills goes by the name Blaxel.